"Reduced MCP session initialization overhead" is a draft announcement kept in Anthropic's claude-ai-mcp GitHub repository, the communication hub for MCP (Model Context Protocol) integration in Claude.ai. The file, drafts/announcement-session-changes.md, carries the status "Draft - needs comms review". Its summary reported that Anthropic had cut down how many initialization handshakes take place when Claude.ai connects to MCP servers, in these words: "We've reduced the number of initialization handshakes when connecting to MCP servers."